Someone studying for a certification or an exam, getting ready for an interview or preparing a presentation belongs to the audience that Kuliko describes for its study product. The scope can run from one chapter under review to a whole course being mastered. This description comes from the Claude marketplace listing for the plugin called Kuliko AI.